**A hint that points to settings pages instead of slash commands**

In a Claude Code session run by the Claude Desktop app, one error's hint omits `/usage-credits` and `/model` and refers you to the web instead. Team and Enterprise users are told to enable usage credits at claude.ai/admin-settings/usage or to ask their admin; otherwise the hint directs you to the claude.ai usage settings page. The error in question is `Usage credits required for 1M context`.